"I can't move my laptop to our organization, and my API account sign-in isn't there," a data analyst writes to Mei-Ling, who runs IT for a regional insurer. Mei-Ling had recently locked every device to a single way of running Claude Desktop.

Both symptoms come from `deploymentMode`, the managed key (Claude Desktop 4.16336.0 or later) that restricts a device to the organization's own connection (`3p`) or to standard claude.ai sign-in (`1p`). With either value, a user can't move the device to an Enterprise Admin Console organization, and Claude Desktop doesn't offer or accept the Claude API account sign-in.

Mei-Ling does want staff to be able to move devices, but only to the insurer's own organization. For that goal she sets `forceLoginOrgUUID` instead of `deploymentMode`, which allows the move only to her organization.